**We're adding the Compliance API to a Claude Enterprise tenant that has both claude.ai and Console organizations. Which level controls whether it's on?**

The parent level controls it. A Claude Enterprise tenant has exactly one parent organization, which centralizes identity, SSO and SCIM for the workload organizations beneath it. Those workload organizations are called its linked organizations.

Enablement of the Compliance API happens at the parent organization and cascades to every linked organization. The cascade covers both kinds that you have, claude.ai organizations and Claude Console organizations. A tenant with two linked claude.ai organizations and one linked Console organization, for example, enables the API once, and all three are covered by that action.